**Q: Where does my identity provider's JWT go in the request when I trade it for an Anthropic token? I assumed a header.**

It goes in the JSON body, in a field named `assertion`. Workload Identity Federation on Claude Platform uses the `jwt-bearer` grant from RFC 7523 at `POST /v1/oauth/token`:

```json
{
  "grant_type": "urn:ietf:params:oauth:grant-type:jwt-bearer",
  "assertion": "eyJhbGciOiJSUzI1NiIs...",
  "federation_rule_id": "fdrl_...",
  "organization_id": "<organization UUID>"
}
```

All four fields are required. `grant_type` always carries that exact URN, `assertion` is the OIDC JWT from your provider, `federation_rule_id` names the rule to evaluate, and `organization_id` identifies your Anthropic organization. Add `workspace_id` if the rule is enabled for all workspaces or for more than one. The Anthropic SDK can build this request for you from environment variables.